A real-estate site submits listing descriptions to Claude in bulk from a Rust worker. The developer notices that a failed bulk submission came back as an error without another attempt, although ordinary message calls get repeated after the same kind of failure.

This is deliberate in the Anthropic Rust SDK (in beta). Some create methods, such as `client.messages().batches().create()`, are retried in only two cases: after a 429 Too Many Requests response, or when the SDK can't connect. The purpose is to avoid duplicate resources, such as the same batch being created twice.

The SDK's general default is broader, covering connection errors, timeouts, 408, 409, 429 and 5xx server errors. The worker should therefore expect a timeout or 5xx error on batch creation to reach its own code, where it decides whether to submit again.